**Q: Four tool requests came back in one Claude response. Am I bound to execute them top to bottom?**

For your own tools, you're not. The Claude API prescribes no execution order when an assistant turn holds multiple `tool_use` blocks (the content blocks that each describe one tool call). Scheduling belongs to your application, and three approaches are all valid:

- Start them concurrently, with `Promise.all` or `asyncio.gather`.
- Run them one after another in the order they appear.
- Combine the two, for instance two calls together and then the other two in sequence.

The computer use tool and the browser use tool are stricter exceptions. When Claude returns several of their member tool calls in a turn, you must run those sequentially in the order given and stop at the first failure.